**Expiry of a message thread**

A message thread, the Claude Messages API beta feature that keeps a conversation on the server, is best-effort and short-lived. It expires 5 minutes after its last request. The 5-minute window starts over with each response that the API stores, so a loop whose turns arrive quickly and get stored keeps extending it. Separately, the API deletes the thread no more than 1 hour after its last use.